**Q: My strict tools return a 400 on Claude Sonnet 5.6. Some schemas come from an MCP server and contain `x-order`. Don't the SDKs clean that up?**

Not for strict tools. On Claude Opus 5.6 and Claude Sonnet 5.6, a structured outputs schema returns a 400 when it contains a keyword that isn't part of JSON Schema. A custom `x-order` qualifies, and so does OpenAPI's `nullable`.

The SDKs leave such keywords in place in strict tools (tools with `strict: true`, whose inputs are held to their schemas) and in raw schemas. You may not have typed them yourself: they can come from Pydantic's `json_schema_extra`, Zod's `.meta()` or an MCP server's schema. Inspect the schema you send and remove them.